**Code review: credentials for a bare-mode Claude Code job**

The script under review runs Claude Code non-interactively (`-p`) in CI:

```bash
export CLAUDE_CODE_OAUTH_TOKEN=your-token
export ANTHROPIC_PROFILE=default
claude --bare -p "Summarize the failing tests"
```

**Line 1.** A token from `claude setup-token` is designed for this kind of setting. It is a one-year OAuth token for CI pipelines and scripts where nobody can log in through a browser. It authenticates with a claude.ai account on a plan that includes Claude Code, such as Pro, Max, Ultra, Team, or Enterprise. The trouble is line 3: `--bare` turns on bare mode, and bare mode does not read `CLAUDE_CODE_OAUTH_TOKEN`.

**Line 2.** This fallback has no effect either. `ANTHROPIC_PROFILE` names an Anthropic profile, a credential configuration file, but Claude Code skips profiles and Workload Identity Federation variables in bare mode. It skips them in Claude Desktop and in cloud sessions as well.

**Option A: keep `--bare`.** Authenticate with a Claude Console key in `ANTHROPIC_API_KEY`, or with an `apiKeyHelper` script whose output supplies the credential.

```bash
export ANTHROPIC_API_KEY=your-key
claude --bare -p "Summarize the failing tests"
```

**Option B: keep the token.** Drop the flag so that Claude Code reads the variable.

```bash
export CLAUDE_CODE_OAUTH_TOKEN=your-token
claude -p "Summarize the failing tests"
```

Before choosing option B, confirm that the job doesn't depend on claude.ai connectors or Remote Control. The token can neither fetch those connectors nor establish a Remote Control session. Any MCP servers configured locally for the job continue to work.